`max` effort without image tools was outperformed on chart reading by `high` effort with them, in testing of Claude Sonnet 5.5. The run with tools read charts more accurately and cost a fraction as much. Effort sets how much the model thinks, and the tools in question let it crop, zoom, or run code on the image. For charts, supplying those tools helps Claude Sonnet 5.5 more than raising effort does.